**Q: I'm taking inventory of the tools each of our Claude connectors exposes. My count for Jotform App Builder is nine. Does that check out, and what are the exact names?**

Nine is correct. The Claude marketplace listing for Jotform App Builder, the connector for building and managing no-code apps in Claude, shows these tools:

- `send_feedback`
- `create_app`
- `edit_app`
- `search`
- `list_submissions`
- `fetch`
- `download_app_mobile_export`
- `get_teams`
- `mcp_app_request`

The listing gives the tools by name only, without parameters or individual descriptions. Its sample prompts are all plain-language requests, such as asking for a restaurant menu app, and none of them mentions a tool by name.